Arjun already uses Claude with Google Drive and Slack, and now he wants to use Plaid with Claude as well. He has read that web connectors, the links that let Claude access outside apps and services, are available to all users on Claude, Cowork, Claude Desktop and Claude Mobile, so he expects Plaid to follow the same rules as his other connections.

Plaid is a special case. It is part of Personal Finance in Claude, and it has its own requirements and limits. The general availability of web connectors therefore doesn't tell Arjun everything about Plaid. Before planning around it, he should check the requirements and limits of Personal Finance, since those are the ones that govern Plaid in Claude.